Customers of a no-code chatbot builder pick two models from dropdowns: one that does the work and one that it asks for guidance. Some combinations fail as soon as the customer clicks Save, and the developer wants to know which ones to offer.

The builder runs on Claude Managed Agents (beta), where the guiding model is the advisor, set in the `advisor` member of the `multiagent` block. The platform validates the pairing when the agent is saved, and two rules apply. The advisor model must meet a minimum capability bar, and the agent's own model must not be more capable than its advisor, though equals can pair. An invalid pairing returns a 400.

The valid pairs mirror the executor-advisor table of the Messages API advisor tool, where the executor is the model doing the work. One valid pair is an agent on `claude-sonnet-5-6` with `claude-opus-5-6` as its advisor.